**Reading an article's text with Claude's browser use tool**

Articles, documentation and similar text-heavy pages are a good fit for a plain-text read that puts the main article content first. The Claude API's browser use toolset (`browser_toolset_20260801`) has a member for this, which your application's executor answers with a `text` block holding the text that is visible on the page. No input is required, though `tab_id` can point the read at a tab other than the active one. The member's name is `get_page_text`.